Removing earlier attachments can rescue a failed PDF retrieval on the Claude API. The PDF page and size limits apply to the request, and any PDFs or images already in the conversation use up part of them. When the PDF that the web fetch tool retrieves would push the total over, the `web_fetch_tool_result` block holds an error in place of the document, with `error_code` set to `content_too_large`.